**Getting a 400 from Claude: "Multiple anthropic-allowed-org-ids headers". What's the fix?**

Set your proxy to overwrite each header instead of appending a duplicate. The message comes from Tenant Restrictions, Claude's network-level access control for Enterprise plans and Console organizations, in which your proxy injects the `anthropic-allowed-org-ids` header to list approved organizations. It means that one header name appeared more than once on the same request.

Repeating the header name is not how you send a longer list. An allowlist too long for one line is split across differently named continuation headers (`anthropic-allowed-org-ids1` and onward), with `;n=K` on the base header declaring the total number of lines. Each of those names should also appear only once per request.